board-minutes, deal-team-summary and ai-tool-handoff are the three skills without slash commands in the corporate-legal plugin of Anthropic's Claude for Legal. board-minutes drafts board or committee minutes in house format. deal-team-summary aggregates diligence findings into a deal briefing. ai-tool-handoff detects Luminance or Kira and QAs bulk-tool output. The plugin also has a scheduled agent, dataroom-watcher, which monitors uploads to the VDR (virtual data room) and posts checklist status.